The Meeting SDK iOS 5-Minute Preflight Runbook, included in the partner-built Zoom plugin for Claude, sets out a four-step lifecycle order for an iOS integration:

1. Initialize the SDK and register event handlers.
2. Authenticate the SDK session/token.
3. Join or start the meeting or webinar with role-appropriate credentials.
4. Handle in-meeting events and network/media state updates.

The developer confirms that the app follows this order before moving to deep debugging.